Priya maintains a billing service and often keeps one Claude Code conversation open for most of a working day. She recently switched renderers and wants a quick way to confirm the change took effect, and she also wonders whether such a long conversation will keep eating more memory.

Claude Code's fullscreen rendering, a research preview in the CLI, answers both concerns. In this mode the input box is pinned to the bottom of the screen rather than shifting as output streams in. Priya can watch it while Claude works: if the box holds still, fullscreen rendering is active. Running `/tui` with no argument also prints the active renderer.

On memory, fullscreen rendering keeps only the visible messages in its render tree. Memory use therefore stays constant however long her conversation gets.